An infrastructure engineer at a manufacturer notices that he usually learns about a fault only after several employees have reported it. He would like something to look for trouble earlier and give him a head start on the fix.

Serval describes a capability for this in its Claude Marketplace listing, under the line "Fix problems before they become tickets." Serval is an AI-native service management platform powered by Claude, and it includes background agents. According to the listing, these agents do three things: they find issues in the customer's environment, trace root causes, and draft remediations. The listing's verb for the last step is "draft." For the engineer, the described output is an identified issue, a traced cause and a proposed fix, with the aim of addressing the problem before employees file tickets about it.